**Python, please: how do I make the vault for my `wag` credentials? Slightly worried that agents using it will all look like one caller.**

With the Python SDK, create the vault and keep its ID, since adding a credential requires it:

```python
vault = client.beta.vaults.create(display_name="Service accounts")
print(vault.id)
```

The agents won't blur together. In Claude Managed Agents, a `wag` credential (for workload authorization grants, a beta available by request) specifies which MCP server to call and says nothing about which agent is calling. Identity comes from the grant, the short-lived JWT Anthropic signs: each agent's grant carries its own agent ID. Every agent also gets its own access token. A triage agent and a reporting agent can therefore use the same vault and remain distinct callers.